**Q: I figured Anthropic's grant-rfp-writer skill would say never to reuse text from an old proposal. True?**

Not so. The grant-rfp-writer skill, from Anthropic's small-business plugin, advises reusing aggressively, and then reading every reused paragraph against the current requirement and the current recipient before it stays. It names three reliable failures from copied text: the wrong agency name survives, an outdated number survives, and the text answers a requirement other than the one now being asked. Any of the three reads as carelessness to an evaluator, the skill says. Its bad example is an opening line addressed to the Department of Veterans Affairs that was left in a submission to the Army Corps of Engineers.